`claude-local-skills` is the IndexedDB database where Claude for M365 keeps skills on the device. It contains the skills a user uploaded, including any templates bundled with them, and the skills Claude drafted that the user saved locally. The database is scoped to the device profile, not to the individual user, so anyone who reaches the same store shares those skills. This sharing arises only where people use a single operating system account.